**NOS connector listing for Claude: English and Dutch both?**

Correct, the NOS connector's page in the Claude marketplace is written in both languages. Its tagline pairs the two in a single line: "View the latest news - Bekijk het laatste nieuws". The description follows the same pattern, with English first. The English text says, "Stay up to date with the NOS connector in Claude. Easily ask your news questions and get answers based on the best of nos.nl." After it comes the Dutch version: "Blijf bij via de connector van NOS in Claude. Zo stel je gemakkelijk je nieuwsvragen en krijg je antwoord gebaseerd op het beste van nos.nl."